**How to look up a Plugin and compare its versions with curl**

This procedure uses Get Plugin, the Claude API endpoint `GET /v1/organizations/plugins/{plugin_id}`, which returns one Plugin object. It works for Claude Enterprise organizations only, excluding those with HIPAA readiness enabled; Claude Platform (Claude Console) organizations do not have the Plugins API.

1. Put the Plugin's ID in `PLUGIN_ID`. Plugin IDs are strings prefixed `plugin_`.
2. Put an accepted key in `ANTHROPIC_API_KEY`, for example an Admin API key with the `read:plugins` scope.
3. Send the request:

```bash
curl https://api.anthropic.com/v1/organizations/plugins/$PLUGIN_ID \
    -H 'anthropic-version: 2026-10-21' \
    -H "Authorization: Bearer $ANTHROPIC_API_KEY"
```

This command carries no beta header, and none is needed. The endpoint accepts `anthropic-beta: ce-plugins-2026-09-01` but does not require it. Leaving it out has one consequence: the request must then send `anthropic-version`, which is why the command sets that header to `2026-10-21`.

4. Find the three version fields in the 200 response. A sample response for a Plugin named `code-review-helper` contains:

```json
{
  "latest_version_id": "pluginver_01KaZmQpRsTuVwXyZ2b4c6d8",
  "served_version_id": "pluginver_01K9wPcHd4Rm2Tx8Vq6Ln3Sb",
  "served_version_pinned": true
}
```

Both IDs start with `pluginver_`, and in this sample they are different values. Read `latest_version_id` and `served_version_id` separately instead of treating one as a copy of the other, and note the boolean `served_version_pinned`, which is `true` here.